**Removing checkers from my tutor agent: does the advisor go too?**

*I stripped out the voter and auditor subagents from my Claude Managed Agents homework solver to cut cost. It still consults an advisor while working. Same problem?*

It is a different matter, so that cleanup doesn't require removing it. In Claude Managed Agents (beta), an agent that solves problems one at a time should avoid extra passes: additional solvers, checkers, voters or auditors that redo or grade the same answer, or a client-side re-check through another session or model call. Each of those multiplies the cost of every answer.

An advisor is consulted by the agent mid-turn, while the agent is still working out its own reply. It does not count as an extra pass over the answer, and whether to use one is a separate design choice.